A valid Zoom account that has cloud recording quota, a user who is the host or has been granted permission to record, and a session where the feature is switched on: all three must be in place before a session can be saved to Zoom's cloud storage. The partner-built Zoom plugin in Anthropic's `knowledge-work-plugins` repository lists these as the prerequisites for cloud recording with the Zoom Video SDK on Windows.